# Decision guide: customising the agent in "Ship Your First Managed Agent"

Once a part of the "Ship Your First Managed Agent" workshop (anthropics/cwc-workshops) passes its check, the participant may ask Claude Code for an optional change. Participants do not edit files by hand. Claude Code makes the change in the file that the workshop's CLAUDE.md names.

**Which file controls what?**

| To change | Part | File |
|---|---|---|
| What the commander is told | 1 | `prompts/commander.md` |
| How an investigator is briefed and what it hands back | 2 | `prompts/investigator.md` |
| What the team already knows | 3 | `memory-seed/*.md` |
| What the postmortem must contain and how it should look | 4 | `skills/postmortem-report/SKILL.md` |

**When does the change apply?** It takes effect on the next dashboard rerun or the next `check.py` run. The result in Claude Managed Agents depends on the file. An edited prompt becomes a new agent version, an edited skill folder becomes a new skill version, and an edited `memory-seed/` becomes a freshly seeded memory store.

**Is a new session needed?** Yes. A session that is already running keeps what it started with, so the change shows only in a session started afterwards. The workshop notes add a related fact about memory: memory stores attach when a session is created, and not later.

**What if an output file is missing right after a turn?** According to the same notes, files that the agent writes under `/mnt/session/outputs/` appear in `files.list(scope_id=session_id)` a few seconds after the turn ends. A short wait is therefore expected before a file is listed.